The statement made under penalty of perjury is one of six required items in a written copyright infringement claim to Anthropic concerning a Claude user. It covers two points. First, the information given in the notice is accurate. Second, the claimant is the copyright owner or is authorized to act on the copyright owner's behalf. The claimant makes this statement personally as part of the notice.